**Design note: how much Claude Desktop on 3P trusts a bootstrap server**

A bootstrap server returns configuration that Claude Desktop, on third-party (3P) deployments, applies at launch. It can deliver sign-in addresses, inference endpoints, helper scripts and connectors, and three mechanisms govern that exchange.

*Authentication of the fetch.* `bootstrapOidc` names an OpenID Connect provider for a browser sign-in. When it is unset and the device supplies headers through `bootstrapHeaders` or `bootstrapHeadersHelper`, the app treats those headers as enough and asks for no per-user sign-in. Should a sign-in run as well, its token outranks the helper's `Authorization` value.

*Origin pinning.* For keys labeled Origin-pinned, Claude Desktop discards a delivered URL whose origin differs from that of `bootstrapUrl`. Configuring `bootstrapOidc` removes this restriction, so a headers-only design keeps it in force.

*User consent.* For keys labeled Consent required, a delivered value applies once the user approves it, unless machine-scoped device management set the server's address. The boolean `trustBootstrapDelivery` ("Trust bootstrap-delivered settings", since 1.26832.0) overrides that default:

| `trustBootstrapDelivery` | Result |
| - | - |
| `true` | The consent prompt is skipped. |
| Unset | The prompt is skipped only if machine-wide device management set the bootstrap URL. |
| `false` | Users are asked, even when a machine-wide profile sets `bootstrapUrl`. |

Pinning and consent concern bootstrap-delivered values only. A value set in an MDM profile, the local configuration file or the Enterprise Admin Console needs no approval and may point to another origin.